**Where the workspace ID goes on AWS versus Google Cloud**

*I'm porting a vault credential delete from Claude Platform on AWS to Google Cloud (Anthropic managed). Do I keep identifying the workspace the same way?*

Anthropic's example requests for the beta Delete a Credential endpoint handle it differently on each platform. On Claude Platform on AWS, the workspace is named in a header:

```
-H "anthropic-workspace-id: $ANTHROPIC_AWS_WORKSPACE_ID"
```

The Google Cloud (Anthropic managed) example sends no such header. It places the project and the workspace ID in the URL path instead:

```
https://claude.googleapis.com/v1/projects/$ANTHROPIC_GOOGLE_CLOUD_PROJECT/locations/global/workspaces/$ANTHROPIC_GOOGLE_CLOUD_WORKSPACE_ID/invoke/v1/vaults/$VAULT_ID/credentials/$CREDENTIAL_ID
```

Authentication changes as well: the AWS request is signed with SigV4, while the Google Cloud request uses a gcloud access token as its bearer token.